A lead who replied to an email within the past 14 days gains 15 points in the HubSpot lead-triage skill from Anthropic's small-business plugin. Opening an email within 7 days without replying is worth 8, and visiting the site within 7 days is worth 5. Being contacted more than 3 times with no reply removes 5 points. Anything older than 30 days is worth 0. Together these rules make up the skill's Engagement dimension, which ranges from 0 to 25.